**I deleted a plugin from our Claude Code marketplace catalog, but it's still sitting on everyone's laptops. Can I make it uninstall?**

Yes. Add `"forceRemoveDeletedPlugins": true` at the top level of your `marketplace.json`, the catalog file that lists your plugins. With that flag, Claude Code uninstalls removed plugins from users' machines rather than leaving a copy behind.

```json
{
  "name": "your-marketplace",
  "owner": { "name": "Your Org" },
  "forceRemoveDeletedPlugins": true,
  "plugins": [
    { "name": "code-formatter", "source": "./plugins/code-formatter" }
  ]
}
```

One exception applies on Claude Code v2.1.348 or later. If a user's marketplace source is of type `github` or `git` and has a `path` field set to anything other than `.claude-plugin/marketplace.json`, removed plugins stay installed for that user even with the flag on.